**Q: On-demand compaction is generally available on every Claude model, with no special header. Correct?**

No, on each count. Anthropic's changelog entry of September 14, 2026 describes on-demand compaction as a beta feature, offered on select models on the Claude API rather than on all of them. It is used with the `compact-2026-09-04` header.

On-demand compaction is the feature that lets an application choose when a conversation is summarized, rather than waiting until it hits a limit. With a supported model and that header, the application sends the top-level `compaction` parameter and receives a signed compaction block summarizing the messages it sent.